A backend developer named Tomás is wrapping several Claude API calls in a small client library. He has reached the function that fetches the files of a skill and is unsure how many arguments it needs. His first draft accepts only the skill's identifier.

One argument is not enough. The Download Skill Version Content endpoint, a beta endpoint of the Claude API that returns a zip archive, has two path parameters, and both are strings. The first, `skill_id`, says which skill is meant. The second, `version`, says which version of that skill should have its content downloaded. Both appear in the URL:

```
GET /v1/skills/{skill_id}/versions/{version}/content
```

Tomás changes the function to take two string arguments and places each one in its slot in the path.